A 3D-print farm's assistant began slicing a large model (`toolu_01`) a few turns back. The operator then asked about filament stock, Claude's response came back empty, and the app dropped it. Now the slicer has finished.

This is the simplest case for async tools on the Claude Messages API, which let an application answer a slow call with `status: "running"` and send another `tool_result` later. With the response left out of `messages`, the operator's message is still last, and it has no block for `toolu_01`. The app adds the new result to it, and it would do the same if the result were another running one. Other blocks in the message stay as they are.

```json
{ "type": "tool_result", "tool_use_id": "toolu_01", "content": "Slice job 7: done, 14 h print time" }
```

Different handling applies only when the message already holds a result for that call, since one result per call is the limit.